Packets can be handled silently while a Zoom RTMS lifecycle is inactive, and an integration prevents that through gating. It drops or refuses media packets that belong to an inactive session, requests only media types that fit its processing path, and offers an endpoint that reports pipeline status so the state can be observed. The Zoom plugin for Claude, in the anthropics/knowledge-work-plugins repository, lists these measures in the media subscription and gating step of its RTMS 5-Minute Preflight Runbook.